Giving a Managed Agents agent an MCP server such as the GitHub one at `https://api.githubcopilot.com/mcp/` involves two entries in the beta call `$client->beta->agents->create()`: a server declaration and a toolset that points back to it. They are linked by a shared name, here `github`. The Claude PHP SDK builds the toolset with `BetaManagedAgentsMCPToolsetParams` and the declaration with `BetaManagedAgentsURLMCPServerParams`, each imported from `Anthropic\Beta\Agents`.

```php
use Anthropic\Beta\Agents\BetaManagedAgentsMCPToolsetParams;
use Anthropic\Beta\Agents\BetaManagedAgentsURLMCPServerParams;

$server = BetaManagedAgentsURLMCPServerParams::with(
    name: 'github',
    url: 'https://api.githubcopilot.com/mcp/',
);
$toolset = BetaManagedAgentsMCPToolsetParams::with(mcpServerName: 'github');

$agent = $client->beta->agents->create(
    name: 'GitHub Assistant',
    model: 'claude-opus-5-6',
    mcpServers: [$server],
    tools: [$toolset],
);
```